**Create Agent on Amazon Bedrock: a sample request body**

Create Agent (`POST /anthropic/v1/agents`) makes a Claude Managed Agents agent on Amazon Bedrock (beta) from a JSON body. The body below sets the IAM role in `execution_identity`, an inference profile ID in `model`, a name, a description, metadata, a sandbox folder of skills, a system prompt and the built-in agent toolset. Replace `<system prompt>` with your own text.

```json
{
  "execution_identity": {
    "role_arn": "arn:aws:iam::111122223333:role/ExampleAgentRole",
    "type": "aws_role"
  },
  "model": "us.anthropic.claude-sonnet-5-5",
  "name": "My First Agent",
  "description": "A general-purpose starter agent.",
  "metadata": {"foo": "bar"},
  "skills": [{"path": "/workspace/skills", "type": "sandbox_path"}],
  "system": "<system prompt>",
  "tools": [{"type": "agent_toolset_20260401"}]
}
```